**Valid roles for a service account in a workspace?**

There are four. When you add a service account with the Claude API's beta endpoint `POST /v1/organizations/workspaces/{workspace_id}/service_accounts`, the `workspace_role` body parameter has the type `BetaNoBillingWorkspaceRole` and takes one of these strings:

- `"workspace_admin"`
- `"workspace_developer"`
- `"workspace_restricted_developer"`
- `"workspace_user"`

Put the chosen value next to `service_account_id` in the JSON body, for example `"workspace_role": "workspace_developer"`. The role applies to the workspace named by `workspace_id` in the path. The request itself must be authorized with an `org:admin`-scoped OAuth access token, since an Admin API key does not work here.